Month-end-prep, a skill in Anthropic's Small Business plugin, keeps its CSV and statement-upload path even though it supports connectors for ledgers, Shopify, Ramp, Expensify and payroll. On that path the owner supplies exported CSV files and uploaded statements instead of live connections. The skill lists it among the things that the added connector sources do not change, and states that it "still produces a full close."